**Q: Hi! First week with the Anthropic Python SDK. I'm writing a little terminal script that asks Claude a current-events question, and I want the words to appear on screen while it's still answering. Claude also needs to search online. Can both happen in one call?**

Yes. Open the stream with `client.messages.stream()` in a `with` block, include the web search tool in `tools`, and loop over `stream.text_stream`, which yields text as it arrives:

```python
import anthropic

client = anthropic.Anthropic()

with client.messages.stream(
    model="claude-opus-5-6",
    max_tokens=1024,
    tools=[{"type": "web_search_20250305", "name": "web_search", "max_uses": 5}],
    messages=[
        {"role": "user", "content": "What is the weather like in New York City today?"}
    ],
) as stream:
    for text in stream.text_stream:
        print(text, end="", flush=True)
```

This request runs on Claude Opus 5.6 and asks about today's New York City weather. Replace the user message with your own question.